An IT manager at a university is comparing automation helpers. The last one her team tried wrote the file and then left them alone with deploying it, running it and maintaining its reference data. She asks which stages a new candidate actually handles.

For the CrowdStrike Falcon Fusion plugin in the Claude marketplace, the answer is a set of five specialized skills that its listing says cover the full lifecycle of a Falcon Fusion workflow. They are orchestration, authoring, deployment, execution, and lookup file management. The lookup files in question are Falcon Next-Gen SIEM lookup files, used for threat hunting enrichment. She does not have to pick a skill by hand: the plugin's skill router hook detects workflow intent and loads the correct one before Claude starts working.